An engineering manager, Hannah, is wary of letting a tool take her team's finished changes all the way into the main branch. Before approving anything, she asks what happens at each stage and who presses the final button.

With Claude Code's `/ship` command, a change goes through four steps after a developer types it:

1. **Pull request**: `/ship` can commit the work, push the branch, and open the pull request as the developer.
2. **Review**: Claude reviews the change with `/code-review`.
3. **Watch**: Claude keeps checking the pull request from the Claude Code session, works on failing checks, merge conflicts, reviewers' comments, and its own review findings, and pushes fixes.
4. **Merge**: once the pull request is ready, the developer merges it.

That last step answers Hannah's question. Claude helps get the pull request ready, and a person on her team merges it.